A front-end developer named Tomás inherited a Node.js server built on the Model Context Protocol (MCP) from a colleague who changed teams. He thinks visually and wants to explore it on screen instead of reading terminal output.

The Web client of the MCP Inspector suits him. It is a full graphical inspector that runs in the browser, the richest of the Inspector's three clients, and the default mode, so he passes no mode flag at all. There are two ways to start it. Tomás can give it the command that launches his local stdio server, or he can start it with no target and add servers from the UI afterwards.

```bash
# Launch the web UI and connect to a local stdio server
npx @modelcontextprotocol/inspector node path/to/server/index.js

# Or launch with no target and add servers from the UI
npx @modelcontextprotocol/inspector
```